**Q: So I'm putting together our yearly sustainability report and browsing the theme-factory skill in anthropics/skills. Forest Canopy sounds like it was meant for this sort of thing. Am I reading it correctly?**

Yes, sustainability reports are one of the uses that the theme names. The Forest Canopy file in Anthropic's theme-factory skill, `skills/theme-factory/themes/forest-canopy.md`, has a "Best Used For" heading with five items: environmental presentations, sustainability reports, outdoor brands, wellness content and organic products. Your report falls under the second item. The same file describes Forest Canopy as a natural and grounded theme whose earth tones are inspired by dense forest environments.